**I'd guess Anthropic's engineers want live production data for agent evals rather than a curated set of old cases, and want security review started early. Am I right on both?**

You are. In the readiness checkpoint of the playbook from Anthropic's forward deployed engineering (FDE) team, the data access item calls for read access to live production data, ideally with a way to snapshot it. That lets the team build evals from snapshots of live systems rather than hand-picked historical cases, and it helps the team reach production shadow mode, where the agent runs alongside the people doing the work today, sooner. The security and compliance item requires the review path to be identified and started early enough to run in parallel with the build, rather than at go-live.